Fetching or canceling a Claude Message Batch, a bundle of Messages API requests run asynchronously, names one batch by its ID. Listing is different in the Claude Go SDK: no ID is passed, only a context and a params struct. A limit of 20 is expressed through a helper as `anthropic.Int(20)` and assigned to `Limit` in `anthropic.MessageBatchListParams`, the struct that `ListAutoPaging` accepts.

```go
// One batch: needs an ID
batch, err = client.Messages.Batches.Get(ctx, batch.ID, anthropic.MessageBatchGetParams{})

// Listing: no ID
iter := client.Messages.Batches.ListAutoPaging(ctx, anthropic.MessageBatchListParams{Limit: anthropic.Int(20)})
```